**The CAPTCHA card in Claude Desktop on third-party (3P)**

The CAPTCHA card is a notice that Claude can show in a task when a website asks whether the user is human. It's available in Claude Desktop on third-party (3P) version 20.3155.0 or later. The card names the site that is asking and gives the user two choices. **Go to the page** lets the user complete the check, and **Dismiss** has Claude leave the check alone.